A team that hosts Claude Managed Agents itself may want its agents' recent sessions examined for risky acts. If the deployment's inference provider is Microsoft Foundry, Amazon Bedrock, the Claude API, or Claude Models on Google Cloud (Google managed), a self-hosted feature can do this. It looks back over 28 days of sessions for the chosen agents and puts a flag on those that carry risk. That feature is named risk detection.